Ben, a freelance web developer, works in Claude Desktop with telemetry turned off. Claude asked him which of two page layouts to build, and he closed the session before choosing. He wants to know whether the work carried on without his reply.

On Claude Code 2.1.328 (November 19, 2026) or later, it doesn't. That release changed Claude Desktop and Agent SDK sessions to end the turn when closed with a question open, instead of continuing without an answer. The change covered sessions on third-party providers and sessions with telemetry or feature flags off.

Ben's setup qualifies because telemetry is off, so closing the session ended the turn at the open question. A developer whose Agent SDK application runs on a third-party provider gets the same result when a session closes with a question pending.